**Observe, answer, rewrite: hook styles in `first-mod`**

Observe, answer and rewrite name the ways the hooks (event handlers) of the example Claude Code mod `first-mod` treat their events (v2.1.287 or later). An observing hook returns `next(e)`, so things proceed as usual. An answering hook returns its own result and never calls `next`. A rewriting hook calls `next` with a modified copy of the event `e`.

```javascript
// Observe
on('tool.call', async ($, e, next) => {
  return next(e)
})
// Answer
on('command.run', { command: 'tally' }, async () => {
  return { text: 'Tally text' }
})
// Rewrite
on('ui.render', { component: 'Spinner' }, async ($, e, next) => {
  return next({ ...e, props: { ...e.props, suffix: ' · extra…' } })
})
```